**There's a tiny button buried in a crowded dashboard and I can't describe where it is. Any easier way to point Claude in Chrome at it?**

Show it with a picture. Claude in Chrome, the browser extension for paid Claude plans, supports visual context sharing in two ways: you can upload an image, or you can capture a screenshot of a specific region of the screen. Either one lets you point Claude to the exact button, field, or detail you mean. For your dashboard, capture the region around the button and tell Claude what to do with it. That is much faster than describing a complex layout in words.